An operations lead administers Claude in her company's Slack. She used up all 20 channel rules for one workspace and needs more. She also wants to add Claude to the company news channel, where only admins can post, without a greeting appearing there.

The Claude Code 2.1.293 changelog entry lists two Claude Tag changes that answer her. The limit on channel rules in Claude Tag admin settings went from 20 to 50. That limit of 50 applies for each workspace and for the organization-wide Slack page, so she has room for 30 more rules in the workspace that was full. The entry also changed Claude in Slack to join announcement channels, meaning channels where only admins can post, without posting its intro. Her news channel fits that description, so Claude joins it without the introduction.